Some regulatory developments impose nothing yet: a request for information (RFI), an advance notice of proposed rulemaking (ANPR), or a proposal still short of final. Anthropic's claude-for-legal regulatory-legal plugin tracks these without automatic reminders and looks at them again when a notice of proposed rulemaking (NPRM) appears or when the date in `due:` arrives. That date marks a revisit, usually the NPRM's expected date or one year out, and is not a deadline for compliance. The gap-surfacer skill labels such items with `gap_type` `watch`.